A developer named Tomás is building an assistant for a travel agency. His prototype makes agents type a special command before the AI can check flight availability, and he wonders whether the model could decide for itself when a lookup is needed.

Tools in the Model Context Protocol (MCP), version 2026-07-28, are designed for this. A tool is an operation that a server exposes to a language model, and MCP tools are model-controlled: the model can discover them and invoke them automatically, guided by its understanding of the context and by what the user asks. Tomás is not forced to abandon his command interface, though. The protocol mandates no specific user interaction model, so an implementation may present tools through whatever interface pattern suits it. For safety, the specification adds that a human SHOULD always be in the loop and able to deny an invocation.